Claude's memory from chats and projects moves with a personal account into a Team or Enterprise organization, unless the organization has memory turned off. Even with memory on, the organization's settings may keep part of it from moving. Claude Code memory follows a different rule, shared with personal settings such as tool settings, notification preferences, and consents: these move unless your organization account already has its own values set for them.